mcp-proxy is Anthropic's proxy for MCP tunnels, and it routes incoming requests by hostname to an upstream MCP server, meaning the private server being exposed to Claude. It expects each upstream address in the form `scheme://host:port`. The port is mandatory and a path is not allowed: the proxy rejects an upstream value containing a path when it loads its config. A valid entry from the `/create-docker-mcp-tunnel` command of the mcp-tunnels plugin looks like this:

```yaml
routes:
  wiki: http://wiki-mcp.internal:8080
```